**A connector tool stays at "Needs approval" despite a Claude Enterprise role grant**

Members sometimes can't choose "Always allow" for a connector tool even though their Claude Enterprise custom role grants it. Role grants can narrow access within an upper limit but can't widen past it. If that limit says "Needs approval," the tool stays there until the limit itself is raised to "Always allow." If it blocks the tool, no role unblocks it and no per-role block is required. This limit is the organization-wide tool policy.